A developer at an investment research firm lets an agent build valuation spreadsheets unattended. Her dashboard shows one spinner, so analysts can't tell whether the agent is still building or its work is being checked.

In Claude Managed Agents (beta, header `managed-agents-2026-04-01`), that distinction is visible on the session event stream. Her session has an outcome, meaning a target result that a separate grader scores against a rubric. Two event families report on it. The `agent.*` events, such as messages and tool use, show the agent moving toward the target. The `span.outcome_evaluation_*` events reveal how many iteration loops have run and how the grader's feedback process is going.

She can feed the first family into an activity log and the second into a review panel. Only outcome-oriented sessions emit `span.outcome_evaluation_*` events, so that panel stays empty for a session with no outcome.